Version 4.6 is the dividing line for how Opus and Sonnet models are asked to think through the Claude API. Below it, a Ruby request names a budget N, with a minimum of 1024 and a value under `max_tokens`, written `thinking: { type: "enabled", budget_tokens: N }`. From Opus 4.6 and Sonnet 4.6 upward, and on Fable / Mythos 5, 5.1 and 5.2, the mode to use needs no budget. It is called adaptive thinking, and the Anthropic Ruby SDK requests it with `thinking: { type: "adaptive" }`.